# Tool annotations in the Claude Agent SDK

A custom tool in the Claude Agent SDK is a function you define so that Claude can call it during a conversation. Besides its name, description, input schema and handler, a tool can carry annotations, which are optional metadata describing how it behaves. Every hint field is a Boolean.

| Hint | Default | What `true` declares |
| :- | :- | :- |
| `readOnlyHint` | `false` | The tool leaves its environment unmodified. |
| `destructiveHint` | `true` | The tool may perform destructive updates. |
| `idempotentHint` | `false` | Repeating a call with the same arguments has no additional effect. |
| `openWorldHint` | `true` | The tool reaches systems outside your process. |

TypeScript takes annotations in the fifth argument of `tool()`, as in `{ annotations: { readOnlyHint: true } }`. Python takes them through the `annotations` keyword of the `@tool` decorator:

```python
from claude_agent_sdk import tool, ToolAnnotations


@tool(
    "get_temperature",
    "Get the current temperature at a location",
    {"latitude": float, "longitude": float},
    annotations=ToolAnnotations(readOnlyHint=True),
)
async def get_temperature(args):
    return {"content": [{"type": "text", "text": "..."}]}
```

Two hints deserve extra attention. `readOnlyHint` governs parallelism: it decides whether the tool can be called in parallel with other read-only tools, and `true` lets Claude batch those calls. `destructiveHint` has an exception to its default. When a tool's `permission_policy` is `always_ask` (a TypeScript-only field requiring Agent SDK v0.3.301 or later), an unset `destructiveHint` counts as `false`, so set it to `true` explicitly on such a tool.

None of these hints enforce anything. A handler that writes to disk still writes to disk when its tool is marked `readOnlyHint: true`, so each annotation has to match what the handler really does.